# Walkthrough: An Analytics Request With and Without Snowflake's Cortex Analyst

Suppose a business user wants an answer to a basic analytics question. The two paths below are built from Anthropic's case study on Snowflake, which integrated Claude into its Cortex Analyst product.

**The manual path**

1. The user cannot get the answer alone, because extracting insights often takes specialized SQL expertise and complex technical workflows. SQL is the language for querying databases.
2. The request joins the data team's backlog.
3. The team may spend days writing the queries, and the user waits.

Snowflake set out to change this with natural language data exploration that still helps customers maintain their security and governance standards.

**The Cortex Analyst path**

1. The user asks the question in natural language.
2. Cortex Analyst converts the question to SQL, which it can do on complex databases.
3. The user obtains insights in real time. Cortex Analyst's insights cover structured and unstructured data.
4. The exchange takes place as conversational analytics, offered at enterprise scale with built-in governance controls.

**For the team that builds on it**

The case study lists two further capabilities. Cross-region inference enables global deployment and access, and sophisticated AI applications can be deployed in days instead of months.

**At Snowflake's scale**

The case study says that Claude, running on Snowflake's governed customer data, accelerates time-to-insight. It also says that Snowflake, with Claude, enhances natural language delivery of data for 10,000+ global enterprises.